Duplicate tags, unused built-in variables, triggers and variables that nothing uses, and paused or Universal Analytics tags are among the things a Google Tag Manager container may no longer need. Finding such leftovers and planning a safe cleanup of them is the job of a skill in PaidSync's Claude marketplace plugin, Google Tag Manager Skills by PaidSync.ai. That skill is named gtm-cleanup.